Picture a chat app on the Claude API where the operator flips a toggle for short replies, or needs to pass along some updated application state. Both cases, a mode switch and injected state, are handled by adding an operator instruction after the newest user message, at the end of `messages`. For the toggle, the TypeScript entry could be `{ role: "system", content: "Terse mode enabled - keep responses under 40 words." }`. Such an entry is a mid-conversation system message. A 400 error comes back when the request's `model` does not support the feature.